Editing the top-level `system` prompt halfway through a Claude API conversation changes the prefix that prompt caching relies on. When new operator instructions turn up late, for instance a mode switch or some injected state, they can go into `messages` instead, leaving the cached prefix intact while still speaking with operator authority. This is the mid-conversation system message, written in TypeScript as shown below. Only supporting models accept it, and the others answer with status 400 and the text `role 'system' is not supported on this model`.

```typescript
{ role: "system", content: "The user is now on step 3 of the tutorial." }
```